**Viewing reference and query cells in one plot**

Seeing reference cells and query cells side by side after scANVI label transfer takes one merged AnnData object. Before merging, every cell is marked as "reference" or "query" in `obs["dataset"]`, and both objects hold their latent coordinates under the same key, `obsm["X_scANVI"]`, taken from the reference model and the query model respectively.

```python
adata_ref.obs["dataset"] = "reference"
adata_query.obs["dataset"] = "query"
adata_ref.obsm["X_scANVI"] = scanvi_ref.get_latent_representation()
adata_query.obsm["X_scANVI"] = scanvi_query.get_latent_representation()
adata_combined = sc.concat([adata_ref, adata_query])
```

Anthropic's bio-research plugin, in the knowledge-work-plugins repository, documents this preparation in the scvi-tools skill's label transfer reference.